A developer named Hana already knows how to turn off telemetry and error reporting in Claude Code on her laptop. Now she is writing the deployment for her team's own session hosts and assumes she must learn a separate set of switches.

She can reuse the ones she knows. In a Claude Code self-hosted environment (public beta, Team and Enterprise plans), the general Claude Code telemetry controls apply to the session child processes that the runner starts: `DISABLE_TELEMETRY`, `DO_NOT_TRACK`, `DISABLE_ERROR_REPORTING`, and `CLAUDE_CODE_DISABLE_NONESSENTIAL_TRAFFIC`. The runner is the process that executes Claude Code cloud sessions on her hosts, and its environment is where these variables go. Once set there, they take precedence over values the server provides, because the runner re-asserts them afterward.